The current Claude lineup has four models, each with a 1M-token context window and a 128K max output on the synchronous Messages API. Claude Sonnet 5.6 is one of them. Claude Fable 5.2 costs $8 input and $40 output per million tokens, has always-on adaptive thinking and a June 2026 knowledge cutoff. Claude Opus 5.6 costs $4 and $20, also has always-on adaptive thinking, and its cutoff is October 2026. Claude Haiku 5.5 starts from $0.10 and $0.50, supports adaptive thinking, and has a June 2026 cutoff.